# Design note: where onboarding instructions live in our Claude Code setup

**Goal.** New engineers should get reasoning along with code changes, follow our release checklist, and be able to give Claude an extra instruction for a single session.

**Rejected: one large custom output style.** An output style sets Claude's role, tone, and format for every response in a Claude Code session. The checklist would therefore shape answers that have nothing to do with releases, and its text would add input tokens, a cost that prompt caching reduces only after a session's first request.

**Chosen design.** Claude Code's features combine, so we divide the work.

- *Reasoning with each change:* the built-in Explanatory style, set in a settings file.

```json
{
  "outputStyle": "Explanatory"
}
```

- *Release checklist:* a skill, meaning instructions for one kind of task. Claude loads it when an engineer invokes it or when the task matches, and other responses are unaffected. Our review procedure will get the same treatment.
- *Extra instructions at startup:* the `--append-system-prompt` flag, passed when launching Claude Code. It extends the system prompt and removes none of the existing content.
- *Unchanged:* CLAUDE.md keeps covering what Claude should know about the project, and hooks keep covering anything that has to be guaranteed. The style governs only how Claude responds.

**Known cost.** Explanatory writes longer responses than Default on purpose, so output tokens will rise. The built-in Learning style, which leaves small pieces of code for the engineer to write, is also longer than Default by design, so switching to it would not avoid the increase. Engineers who no longer need the explanations can pick another style through `/config`.